**I lumped `resumption_token_check_unavailable` in with my other `resumption_` 400 handlers and it never matches. What am I missing?**

The status code. In the Resumable Messages beta on the Claude API, `resumption_token_check_unavailable` arrives with a 529 error, so a handler that looks only at 400 responses won't catch it. It belongs with your 5xx handling: send the resuming request again, carrying the same resumption token.

The usual retry costs hold here too. If the API serves the retry, it bills it, and server tools can run again during that retry. The 400 `invalid_request_error` codes are a separate group (`resumption_request_changed`, `resumption_token_invalid`, `resumption_token_unusable` and `resumption_token_required`), and each has its own fix.